**We're building three search tools around Claude: one over contracts, one over our repo for a coding agent, and one over financial reports. Do embedding models tuned to those fields exist, or is it general-purpose only?**

Voyage AI, an embeddings provider you can use alongside Claude (Anthropic has no embedding model of its own), offers a domain-specific model for each of those areas. An embedding model turns text into a vector so that you can search by meaning.

For the contracts, `voyage-law-2` is the model for legal tasks. The repository search fits `voyage-code-4`, which targets code retrieval and agentic coding. The financial reports go to `voyage-finance-2`, the model for finance-related tasks. More domain-specific training data generally produces better in-domain embeddings, which is the reason to consider these models over a general-purpose one such as `voyage-4`.